# Runbook: entering, observing and leaving Inference hooks shadow mode

**Applies to:** Claude Enterprise organizations. The operator needs the `organization:manage` permission, which only the Owner and Primary owner roles hold.

**Purpose:** Shadow mode exposes the AI security server, the endpoint that returns allow or deny verdicts, to real traffic so that its policy can be tuned before enforcement. The server gets what was chosen for checking and answers exactly as it would when enforcing. Requests continue to the model after a deny, and also when the server can't be reached.

## Enter

1. On the Inference hooks settings page, under **Failure handling**, set **Mode** to **Shadow mode**.
2. Turn on **Enforce verdicts**. Prompts flow to the server only while this switch is on.
3. Confirm that the page shows the **Shadow mode — not blocking** badge.

## Observe

- **Tool calls.** With **Validate tool calls** on, tool call frames reach the server as well, and no tool call is blocked.
- **Refused files.** With **Check files** (beta) on, a few uploads are still refused, for example if Anthropic can't read the organization's settings.
- **Skipped label reads.** If the policy uses Microsoft Purview sensitivity labels, count file frames where `file.sensitivity_labels.type` is `not_checked`. Anthropic either didn't read the labels or didn't finish. Label reads belong to the beta, and while Anthropic pauses them, files that can hold a label return this answer. Under enforcement, a deny will sometimes stop harmless files. An allow will pass labeled files whenever a read is skipped or fails, and a file can be built to cause that failure.

## Leave

Set **Mode** back to **Allow the request** or **Block the request**. Verdicts are enforced again once enforcement is on, and a deny then blocks the request.